**When Inference hooks deny a request, does the user get an explanation? We never wrote a custom message.**

That depends on whether the blocked prompt message is turned on. The boolean `deny_message_enabled` tells you; it's part of the `inference_hooks_configuration` value returned by the Compliance API's `GET /v1/compliance/organizations/{organization_id}/settings`.

If it's true, a message gets added to the error shown for a denied request. The administrator's own message is used where one is configured, and a default fills in otherwise, so in your case the default text would be added. The response won't give you the wording, because the blocked prompt message is never included. The configuration itself is present only while `inference_hooks_enabled` is true and an endpoint has been saved.